Having connected the accounting system, an operations engineer wonders whether Claude's finance setup would also benefit from links to the team's policy documents, mailboxes or chat, and where he can find the full list.

In Anthropic's Finance & Accounting plugin, the `recommendedCategories` field in `.mcp.json` lists seven integration types that enhance the plugin's capabilities:

- `erp-accounting`: GL, subledger and journal entry data
- `data-warehouse`: financial queries and historical data
- `spreadsheets`: workpaper generation
- `analytics-bi`: dashboards and KPI data
- `documents`: storage for policies, memos and support
- `email`: sending reports and requesting approvals
- `chat`: close status updates and questions

All three of his ideas appear, as `documents`, `email` and `chat`. The field names the types; the MCP servers themselves go in the `mcpServers` section of the same file.